Every client in Mei's property management platform already has an account number such as `ACCT-2041`. When she starts tagging Claude requests by client, she plans to send those numbers and avoid maintaining a second identifier.

That shortcut isn't currently possible with user profiles, the opaque per-customer identifiers that platforms built on Claude send with their requests. A request needs the ID that Anthropic returns when the profile is created, and a platform's own customer ID can't stand in for it. Mei should create a profile for each client, store the returned ID, for example next to the account number in her database, and send the Anthropic ID on each request. Her account numbers still have a place: she can add her own ID to the profile as a reference.